**Q: Is it true that a solo lawyer also goes through the firm-associate questions in the litigation-legal cold-start interview?**

It is. In Anthropic's claude-for-legal litigation-legal plugin, the firm-associate path of the `/cold-start-interview` skill runs for two roles, `firm-associate` and `solo`. A solo user finishes Section S3 of the solo path, which covers office management and landscape, and then continues into the firm-associate path. The skill's reasoning is that solo practitioners write briefs, build chronologies and prep depositions as firm associates do, so the case-theory and seed-brief work applies to them too. A seed brief is a prior brief in house style that Claude learns from.